`VectorDB` is a Python class defined in the Claude Cookbook's Contextual Retrieval guide (September 2024). It does three jobs in the guide's Retrieval Augmented Generation (RAG) pipeline, which lets Claude draw on a corpus of documents when answering. First, it converts text chunks into embeddings, meaning vector representations, with Voyage AI's embedding model. Second, it saves those embeddings to disk so they are not computed again, which saves time and API costs. Third, it retrieves the chunks most relevant to a query using cosine similarity.